**Which proxy carries requests to the model**

An infrastructure administrator at a hospital supplier sees that Claude Desktop on 3P opens and signs in normally, yet prompts seem to leave through a different proxy than she expected.

Inference requests come from the agent, the Claude Code engine that runs every session in the Claude and Code tabs. They use one proxy, resolved for the inference endpoint: the gateway URL, or the provider endpoint for Google Cloud's Agent Platform, Amazon Bedrock or Microsoft Foundry. That proxy comes from the managed key `egressProxyUrl` or `egressProxyPacUrl` (honored in Claude Desktop 1.44121.1 or later), or from the OS. If Claude Code managed settings are deployed, inference follows those.

She therefore checks whether Claude Code managed settings are on the device, whether either key is set, and what the OS settings or the PAC (proxy auto-configuration) script return for the inference endpoint specifically.